When a tester at Colin's fintech startup moves into engineering, Colin files two tickets: one to update the company directory and one to change what the person can do in Claude. With SCIM and custom roles set up on Claude Enterprise, the directory change covers both.

To grant access to a feature, Colin adds the member to the appropriate identity provider (IdP) group. On the next sync, the member picks up the custom role assigned to that group. To revoke access, he removes the member from the IdP group, and the permission is removed on the next sync.

Neither change lands until a sync runs. Clicking "SCIM sync" in the Groups section forces an immediate one instead of waiting for the next scheduled sync. The member's role must be "Custom" for custom role permissions to apply.